Everything worked while a knitting-pattern app's sizing agent called Amazon Bedrock. After the team switched to an in-house gateway that accepts Claude API requests and refuses body fields it doesn't recognize, every model call fails.

The likely culprit is `metadata.user_id`, a request-body field that a self-hosted Claude Managed Agents server includes or omits depending on the destination:

- **Sent:** on calls to the Claude API, to Microsoft Foundry, and to a model gateway that accepts the same requests as the Claude API.
- **Never sent:** on calls to Amazon Bedrock, to Claude Models on Google Cloud (Google managed), and to a model gateway that takes another request format.

The switch moved the app from the second group to the first. On those calls, your own proxy or gateway must accept `metadata.user_id`, whose default value is the label `cma-server`. If it rejects the field, every model call fails, so the gateway's validation has to allow it.